The Model Context Protocol (MCP) specification can ship on its planned date even when one feature has a defect with no safe fix available in time. That feature can be taken out of the release along with any changes depending on it, while everything else is published as scheduled. Dropping it requires the steps and the recorded Core Maintainer vote that govern late repairs after hard freeze, 1 month before release, known as the critical fix procedure.